**Q: Besides requests and tokens, is there some other quota I can exhaust when asking Claude Opus 5.6 for JSON that follows a schema?**

There is. On Claude Opus 5.6 and Claude Sonnet 5.6, your organization has a share of time for compiling JSON output schemas. Once that share is used up, you get error code `schema_compilation_rate_limit_exceeded`.

The HTTP status depends on the platform: the Claude API returns a 429, while Amazon Bedrock and Vertex AI return a 529. Retry later, or send fewer different schemas. On Bedrock and Vertex AI, and with HIPAA readiness or a customer-managed encryption key, the error is more likely even with one schema, so send requests more slowly there.